When the Claude Code team needs to say where a project or program stands, it has one document to point at, cites its action items by number, and includes a link to it in each weekly recap. Scheduled routines in Claude Tag refresh the document, and a log of every change preserves how the work has moved over time. Kevin Martin's "How the Claude Code team uses Artifacts" presents this tracker as an up-to-date document and an example of a living artifact.